Identical configurations can score very differently across eval runs; one measured winner in a Claude cost search went from 11 of 20 on its single passing repeat to 6 of 20 later with nothing changed. For that reason a narrow pass, meaning one whose margin above the quality floor falls within the eval's noise bar, is run a second time before it may become the incumbent and reset c*, the cost to beat. The model × effort walk states this as "promotion needs n >= 2 near the floor."